**What fields should my parser expect when a Claude Tag Get Bundle Credential request succeeds?**

A successful call returns HTTP 200 with a `BetaClaudeTagBundleCredential` object, which describes a secret that a Bundle holds for an outside service. The endpoint is `GET /v1/organizations/claude_tag/bundles/{bundle_id}/credentials/{credential_id}` in the Claude API's beta Claude Tag organization API.

Anthropic's example response has eleven top-level fields: `id`, `allowed_hosts`, `auth`, `bundle_id`, `created_at`, `display_name`, `last_used_at`, `path_prefixes`, `read_only`, `type` and `updated_at`. In that example, `type` is `"bundle_credential"`, `id` is `"apc_01SvpyRQK3nN6eH9uhRA7n1q"`, `bundle_id` is `"capp_011CZkZjLP1cWxj5EtMmdgbq"` and `display_name` is `"Internal billing API"`. None of the fields holds the secret, because this endpoint doesn't return it.